A QA tester has Claude step through a web flow in the browser, and a batch of actions fails with "Permission denied" right after the site redirects. Claude Code 2.1.275 fixed this `browser_batch` error by changing how Claude in Chrome behaves in auto mode, the mode in which a classifier approves calls. The browser extension has its own per-site check. In auto mode, Claude in Chrome now skips that check for calls the classifier has approved, which is what bypass mode does as well. The skip is limited to classifier-approved calls. A tester on an earlier version who meets "Permission denied" from `browser_batch` after a redirect in auto mode gets the fix with version 2.1.275.